On a sensitive site, a user should limit what Claude can act on and review each proposed action before approving it. The reason is scope: in the browser Claude's view matches the user's, and on the open web that extends to everything the user can access. Connectors, which link Claude to individual tools, follow the same see-what-you-see principle. Deliberate choices about web access are part of using Claude in Chrome, which by default asks before sensitive actions.